"How Anthropic employees use Claude Tag" is an Anthropic article written by Aleksandra Todorova and dated August 28, 2026. It highlighted three internal workflows built on Claude Tag, the product that brings Claude into chat tools like Slack: producing customer-ready collateral, compiling weekly issue reports, and running legal review. The article also said Anthropic had assembled more than a dozen Claude Tag use case examples inspired by its own work, along with specific prompts and setup instructions.